A product engineer named Aisha asked Claude Code to build a feature from a Slack thread, look for similar code across her GitHub repositories, and check a vendor's web page. She wants to show the result to a contractor and expects the link to reveal only the one repository they both work in.

Sharing a Claude Code cloud or Remote Control session exposes material from outside the session's own code. Recipients can read the results of Claude's GitHub searches, which can include private repositories they can't open themselves. They can read what a connector returned, such as emails, documents and Slack messages. They also see web pages Claude read and screenshots it took.

Before Aisha sends the link, she should read those tool results in the **Verbose** view, which expands tool calls. If the Slack thread or search hits aren't meant for the contractor, the session stays **Private**.